# Worked example: SSH hosts and older servers after the December 17, 2026 update

An administrator runs Claude Desktop as a third-party (3P) deployment without the Admin Console. People open Code sessions on SSH hosts, and `coworkEgressAllowedHosts` lists several hosts. The computers update to v19.39161.1 (2026-12-17), which needs Claude Code 2.1.352 on SSH hosts.

**A host that is one release behind.** The deployment uses `sshHostProgramsPreinstalled`, so the administrator fills a folder on each host with the programs. One host still holds only what the December 15, 2026 release needed: Claude Code 2.1.347 and that release's SSH helper. In 19.39161.1, a missing exact version made Claude fall back to older copies from that folder. The range was Claude Code up to ten versions older, never below 2.1.347, and an SSH helper from the December 15 release or later. This host's copies sit at the lower limit of both ranges. A host holding Claude Code older than 2.1.347 would be outside the range.

**Leftover folders.** The hosts have a `WorktreeCreate` hook that makes a folder for a session. The release gave archived SSH sessions a Delete folder button on installs without the Admin Console. Once the person confirms, the host's `WorktreeRemove` hook removes the folder that `WorktreeCreate` made, along with all of its contents.

**A warning that appears on December 21.** Because `coworkEgressAllowedHosts` lists hosts and the Admin Console isn't used, the deployment matched the conditions for a new warning, shown from December 21, 2026: commands in chats and tasks may stop connecting to older servers. It appears even when every server is new. The administrator sets `disableConfigDeprecationWarnings` to `true`, which hides it until its last day.